**If I switch to keeping the newest turns after a Claude compaction, do I need different success checks or a new way of continuing the conversation?**

You don't. Keep-tail compaction (beta on the Claude API, header `compact-2026-09-04`) leaves recent turns verbatim after a summary, and it differs from the standard on-demand compaction loop in two places only:

1. **The compaction request's input.** The standard loop submits the whole history; this version submits only the older messages.
2. **What follows the returned block.** The standard loop replaces the history with the returned message; this version uses the returned message followed by the turns you kept.

The rules for continuing from the summary apply as before. Your `stop_reason` check stays the same, and so does every request you make after swapping the history.